Using a Claude model that requires data retention, when a legacy zero data retention (Legacy ZDR) arrangement leaves that model uncovered, comes down to which workspace sends the Claude API request. The workspace needs one setting turned on, and its reach should be understood first, because every request from that workspace falls under it regardless of the model called. The setting in question is 30-day retention.